**Q: I set effort to Max in Claude Desktop's Code tab, but my next session didn't start at Max. Bug?**

It's intended. Claude Desktop v2.16120.0 (2026-09-29) changed Max effort in the Code tab to apply to the current session only, matching how the Claude Code CLI treats it. As a result, new sessions no longer start at Max, even if you chose it in an earlier one. When a session needs Max effort, select it in that session. The same release fixed a related problem, where changing the effort level in an open session also changed which model new sessions started on.